**A progress display and the reason a turn ended**

Elena is adding a live activity panel to a document-processing agent. Her code inspects generic messages to guess when a task starts or advances, and when a reply ends early she has no record of why. Version 0.1.46 of the Claude Agent SDK for Python addressed both problems.

It added the message subclasses `TaskStarted`, `TaskProgress` and `TaskNotification` for better type safety when handling task-related events. It also added a `stop_reason` field to `ResultMessage` for inspecting why a conversation turn ended.

```python
if isinstance(message, (TaskStarted, TaskProgress, TaskNotification)):
    print("task event", message)
elif isinstance(message, ResultMessage):
    print("turn ended:", message.stop_reason)
```

With version 0.1.46 or later, Elena drives her panel from the three task classes and logs `stop_reason` from every `ResultMessage`, which replaces her guesswork with typed checks.